**Q: Okay, the tunnel, the OAuth app and both webhooks for the Linear × Claude Managed Agents bridge are set up. How does the agent actually get into my Linear workspace so I can talk to it?**

Start the bridge from anthropics/claude-quickstarts with `bun run dev`, then visit `<url>/oauth/authorize`, where `<url>` is the bridge's public URL, and approve. You should see "Agent installed." The server logs a line of this form:

```
[oauth] installed in "<name>" (<org-id>)
```

The Linear workspace named in that line now owns the bridge. To pin it, put the organization ID from the log into `LINEAR_ALLOWED_ORG_IDS`. After that, @mention the agent in an issue, and its reply arrives as a comment.